**The `mcpServers` key in Claude for Desktop**

`mcpServers` is the key in `claude_desktop_config.json`, the Claude for Desktop configuration file, under which Model Context Protocol (MCP) servers are added. Claude for Desktop shows its MCP UI elements only when at least one server is properly configured. Before adding entries, make sure the app is updated to the latest version. After saving the file, restart Claude for Desktop.